Months after signing the contributor agreement for Anthropic's Claude for Legal project, an in-house lawyer learns that her employer has rights to the work she submitted. She had not obtained permission or a waiver, and she wonders whether she has to tell anyone.

She does. Under section 8 (Notification) of the Claude for Legal Individual Contributor License Agreement v2.2, the contributor agrees to notify Anthropic, PBC of any facts or circumstances they become aware of that would make the agreement's representations inaccurate "in any respect."

The representations are statements a contributor makes in the agreement. In section 4, the contributor represents that they are legally entitled to grant the license and, where an employer has rights, that permission, a waiver, or a separate Corporate CLA exists. In section 5, the contributor represents that each Contribution is their original creation. The lawyer's discovery concerns section 4, so she notifies Anthropic, PBC.